**Q: I've used a fair number of shopping integrations. My understanding is that the Merch Maker plugin for Claude can't charge me or submit an order from inside the conversation. Is that correct?**

That is correct. The Merch Maker listing on the Claude marketplace says that payment and checkout happen securely on merchmaker.ai, never in the chat. It also states that the plugin never places an order or takes payment on its own. The final step belongs to you: you confirm and pay on the checkout page. The chat is where you describe what you need, review priced design options, refine them and save them to a collection, while the purchase is completed on the Merch Maker site.